Some git hosts are SSH-only, while a session's source URL may start with `https://`. In a Claude Code self-hosted environment (public beta, Team and Enterprise plans), the runner that executes cloud sessions on your machines can turn such a URL into the `git@<host>:...` form ahead of the clone. The option that enables this is `--git-ssh-rewrite`, given once for every host to convert. Nothing is rewritten unless you pass it, and it has no matching environment variable.

```bash
--git-ssh-rewrite git.example.com --git-ssh-rewrite code.example.com
```